**Continuing claude.ai work with your organization's inference provider**

Someone who started conversations and projects on claude.ai, and whose organization now runs Claude Desktop in third-party (3P) mode, can carry that work over and continue it with the organization's own inference provider. Tasks and Code sessions still on the computer from a previous install can come along too. The copies land in Claude Desktop's local session store. The feature that does this is Import, run through the **Import from Claude** wizard once an administrator has enabled it.